Seeing only a tool's name in the search output, the developer of a school timetable assistant starts writing a helper that looks up the full schema and injects it into the next message.

That helper isn't needed. The output comes from the Claude API's tool search tool, available on Claude 4.5 and later models, which reports each discovered tool as a `tool_reference` block:

```json
{ "type": "tool_reference", "tool_name": "swap_classroom" }
```

The API expands such blocks into full tool definitions automatically, before showing them to Claude. Developers never perform the expansion themselves.

One condition rests with the developer: all matching definitions must be provided in the `tools` parameter. For the reference above, the request has to contain the complete `swap_classroom` tool, with its `name`, `description` and `input_schema`, even though it carries `defer_loading: true`.